The elasticsearch-anomaly-detection skill, included in the Elastic plugin for Claude, creates and manages Elastic ML (machine learning) anomaly detection jobs via the API. Its description says to use it when setting up jobs on an index or data stream, when configuring jobs and datafeeds, or when opening, starting or stopping them.